**Does spawning a subagent in Managed Agents block until it finishes?**

No. When the coordinator (the delegating agent) in a Claude Managed Agents multiagent session spawns a subagent, the spawn returns right away. The result is not part of that return: the subagent does its work in its own thread, and its report reaches the coordinator in a later turn. Subagent threads run in parallel in the same container, so a coordinator can, for example, send one change to three reviewers and a test writer and merge their reports after they arrive. You write no orchestration code for this; your client still creates one session and reads one stream. Managed Agents is in beta, and the SDK sets the `managed-agents-2026-04-01` header automatically.